# Worked Example: From Discovery to Guidelines in Brand Voice

Suppose someone at Acme Corp uses Tribe AI's Brand Voice plugin for Claude Cowork to produce brand guidelines. They begin by typing:

```
/brand-voice:discover-brand Acme Corp
```

This is a command, an explicit user entry point that triggers a skill workflow. Skills hold the domain knowledge and orchestrate the workflow, and they also activate automatically based on user intent. The heavy autonomous work falls to agents, which search platforms, analyze documents, parse transcripts, generate content and validate quality.

Discovery is orchestrated by the `discover-brand` skill, which has two reference files. Platform-specific query patterns are in `search-strategies.md`, and the ranking algorithm and categories are in `source-ranking.md`.

Now imagine that two Acme documents disagree. Tribe AI's README describes the discovery agent as "autonomous but accountable," meaning that it is designed to show its work with provenance and conflicts. An ambiguity that the plugin cannot resolve, such as conflicting documents, is raised as an open question for team discussion. The README calls open questions "a feature, not a failure": each one carries a recommendation, so the interaction becomes "confirm or override."

The user then asks for guidelines:

```
/brand-voice:generate-guidelines from the discovery report and these 3 PDFs
```

Generation is orchestrated by the `guideline-generation` skill. It also has two reference files: `confidence-scoring.md` documents the scoring methodology, and `guideline-template.md` supplies the full output template.